**Timeline: compaction A, then thinking, then compaction B**

Consider this order of events in a Claude API conversation on `claude-mythos-5-1`. Compaction A runs. With A's block in the history, the model produces some thinking. Compaction B runs later and leaves that turn out, so it is kept. Whether the thinking is still valid depends on B meeting the preserved-thinking conditions; how A was run isn't held against it, since A came first. The reason is binding: in beta compaction (`compact-2026-09-04`), thinking created while a block is in place is bound to that block.